**Q: Our MCP client treats a 401 without `resource_metadata` as a fatal error, since there's no way to locate the auth server. That's right, isn't it?**

It is too early to fail at that point. In the Model Context Protocol (MCP) specification, version 2026-07-28, a client that finds no `resource_metadata` URL in the `WWW-Authenticate` header must fall back to probing well-known URIs on the MCP server. It is looking for the Protected Resource Metadata, the document that names the authorization server.

For an MCP endpoint at `/mcp`, the probes go in this order:

```http
GET /.well-known/oauth-protected-resource/mcp
GET /.well-known/oauth-protected-resource
```

The first probe does not apply when the MCP server is at the root. A server may offer only the well-known URI mechanism, so omitting `resource_metadata` is permitted.